A worker in an engineering firm's analytics pipeline has been stuck for hours, sleeping and retrying because it assumes every 503 means busy servers. The message is:

```text
The local-sessions index cannot currently evaluate retention overrides for this page. Try again later.
```

The Claude Compliance API's local session endpoints, covering sessions on users' machines, send this when a retention or data-handling setting that applies to one or more sessions in the requested range could not be evaluated yet. The retrieve and messages endpoints say `for this session` in place of `for this page`, so a text match should rely on `retention overrides`.

Load is not the cause. The condition depends on the data and settings of the organization that ran the session and can last for an extended period. The worker should not keep its paginated walk open waiting; it should defer that work to a later run.